An older firewall guards the network of a public library system, and it accepts only numeric address ranges, never names. The developer who is connecting Claude to the lending-records tools has been looking up Anthropic hostnames by hand and pasting the results into rules.

MCP tunnels in Claude Enterprise have a defined approach for networks that filter by IP address. For the tunnel stack's connections to Anthropic, allow outbound TCP 443 to the ranges that Anthropic's IP addresses page lists as inbound.

The wording can mislead: the ranges to copy are the ones labelled inbound, yet the firewall rule is an outbound one, since the tunnel stack needs no inbound rules. The rule is for the Anthropic connections, meaning the tunnel client's relay connections and the setup component's calls to `api.anthropic.com`. Registry and MCP server access are separate connections.